**Decision guide: what two Miro champions delegated to Claude Cowork, and what they kept**

Anthropic's Q&A "How Miro's champions run their week with Claude Cowork" interviewed Kate Hostetler, Nicole Judson and Betty Woods of Miro, a company building a collaborative workspace where agents and teams converge. The champions' builds included an influencer content reviewer, an automated project tracker and a thought partner for half-formed problems. The first two show how the work was divided between Cowork and a person.

**Is the task a check against written rules?** Judson, an Influencer Marketing Manager, delegated this layer. She was handling nearly 90 influencers over three events and aiming to have all content live within 48 hours, while small fixes repeated across creators slowed her down: capitalize "Sidekicks," write "Canvas 26" and not "2026 Miro Canvas." Her Influencer Content Reviewer gave each script or caption a first pass against the event brief, covering required topics, product references, naming conventions and anything off-limits before the announcement. She reported that review time was halved and that results on brand consistency and brief adherence were reliably clean.

**Does it call for creative judgment?** Judson kept these decisions. She still assessed authenticity to the creator's voice, whether the story landed, and whether the framing was on-brand without being stiff.

**Is it recurring documentation?** Woods, Scaled Success Lead for Global Programs, delegated it to a scheduled task. Each Friday morning Cowork gathers the week's context from her Slack DMs, emails, calendar and chat sessions and proposes updates to the Miro table that tracks her team's projects.

**Will the output change a shared record?** Woods kept a review step. She looks over the suggestions for a few minutes, and then Cowork, which she said integrates directly with Miro, pushes them to the board.